Would a bigger model blow the per-question spending cap of a public library's catalog assistant? The developer, who is testing ways to speed up this Claude API workload, cannot tell in advance and considers dropping the idea untested, along with a higher effort level.

In a measured latency search, a larger model or a higher effort level does count as a paid lever, a change that costs extra. Its cost per task, however, is known only once it has run. So the sweep, the stage that tests combinations of model, effort level and thinking setting, gives it the quick first pass, which runs on a subset of the eval's tasks. It is then judged on the cost measured there.

The library's developer keeps both candidates in the sweep, reads their cost per task from that quick first pass, and compares the figures with the cost limit per task.